**Can I just describe a new tool in the text of an appended system message?**

*I already add instructions to running Claude conversations with `{"role": "system"}` messages. Do tools work the same way?*

They use the same kind of message but a different payload. On a supported model, a mid-conversation system message carries a new instruction as ordinary message text. To add a tool or change an existing tool's definition, send the definition in a `tool_addition` block instead.

That block has extra conditions: it requires the `inline-tools-2026-09-15` beta header and a platform that accepts that header. It also isn't guaranteed to preserve the prompt cache, because some cases still cause a cache miss. Neither route exists on Claude Sonnet 5, which lacks mid-conversation system messages.